An energy utility's data team asks for one more domain and a new plugin for Claude in their Slack channel. The developer expects to reply "not until we unlock the configuration," then learns an admin has already made both additions.

Those items live in a Claude Tag Bundle. What a Bundle holds includes its instructions, repositories, plugins, credentials, and domains, and people change these in claude.ai. Claude Tag read-only mode doesn't freeze them. With the mode on, an organization owner or a Claude Tag admin can still create a Bundle or change what it holds, and some other people can make limited changes.

Such edits can affect what Claude can use in a channel, so locked attachments don't mean fixed access. The mode is part of the Claude Tag API, a beta available to Claude Enterprise organizations only.